**The `@tool` decorator (Claude Agent SDK for Python)**

`@tool` turns an async function into a custom tool in the Claude Agent SDK for Python. It is imported from the `claude_agent_sdk` package and takes three arguments. The first is the name, which is what the model sees. The second is a description of when to use the tool, which guides the model's decision. The third is a schema written as a dict of Python types, which is converted automatically.

```python
from claude_agent_sdk import tool

@tool(
    "tool_name",
    "When to use this tool...",
    {"arg_name": str, "count": int}
)
async def my_tool(args: dict) -> dict:
    value = args.get("arg_name", "")
    return {"content": [{"type": "text", "text": "result here"}]}
```